**Q: Writing routing rules for our gateway. What will the model names in Claude Code's requests look like?**

By default, that depends on the API format the developer connects with. In the Amazon Bedrock or Google Cloud's Agent Platform format, Claude Code uses the provider's form of the model ID, such as `us.anthropic.claude-opus-4-8` on Amazon Bedrock. In the Anthropic Messages format, selected with `ANTHROPIC_BASE_URL`, it uses Anthropic IDs, such as `claude-opus-4-8`. Claude Code can't see the upstream in the Messages format, so a gateway that forwards those requests to Bedrock still receives Anthropic IDs by default. Write your rules against the ID form for whichever format your gateway exposes to developers.